**Claude Code 2.1.304 compared by where a session runs**

Several changes in Claude Code 2.1.304 depend on the provider, gateway or client in use. The table sorts them by environment.

| Environment | What the release changed |
|---|---|
| Bedrock, Vertex, Foundry, Claude apps gateway, telemetry-disabled sessions | `/auto-mode-setup` is available here too |
| Custom `ANTHROPIC_BASE_URL` | Tool search is on by default |
| Claude Platform on AWS | The `/claude-api` skill uses the `ant` CLI instead of falling back to the SDK or curl |
| VS Code on Amazon Bedrock, Google Vertex AI or Microsoft Foundry, behind an LLM gateway, or with telemetry off | Mods can draw in the chat panel |
| Cloud sessions | The first turn starts without waiting for some plugin MCP servers |

Some rows need more detail. `/auto-mode-setup` is a guided setup that reads the user's project and recent sessions in order to teach auto mode about the environment.

The tool search default comes with a fallback: when the gateway answers 400 or 422, the request is retried without tool search.

The cloud change covers the local (stdio) MCP servers of plugins synced from claude.ai. A new conversation's first turn no longer waits for them, with one exception, a server that sets `alwaysLoad: true`.

One further VS Code entry names no provider. Background sub-agents now appear as a single status line under their Agent card and no longer stream each step into the chat, and the full transcript stays in `/tasks`.